`ThinkingConfigDisabled`, the Anthropic C# SDK class for switching thinking off, returns a 400 on Claude Opus 5.6, Claude Sonnet 5.6 and Claude Opus 5.5, whatever the effort level. A thinking budget is rejected with a 400 as well. Thinking is always on for these three models, so a request either omits `Thinking` or sends `ThinkingConfigAdaptive`, and the two are equivalent.

```csharp
var parameters = new MessageCreateParams
{
    Model = "claude-opus-5-6",
    MaxTokens = 16000,
    // Thinking omitted: same as sending ThinkingConfigAdaptive
    Messages = [new UserMessageParam { Content = "Solve: 27 * 453" }]
};
```